A cap on effort can keep Claude Code sending a level even when you've set `CLAUDE_CODE_EFFORT_LEVEL` to `auto` to send none. Two kinds of cap matter. An organization's per-role limit must be raised to `high` or higher by an admin, followed by a restart of Claude Code. A `maxEffortLevel` setting must be deleted or changed to `max`. The symptom that points to this fix is `/effort status` printing `Effort level: auto (currently <level>)`.